Pick a single repository and enable the agents individually rather than all at once when introducing Anthropic's GitHub pull request agents. Begin with the reviewer, Code Review; next add the agent that pushes fixes, PR Steward; finish with the policy check, Claude Approvals. This is the setup sequence for Claude Ship, which is offered on Team and Enterprise plans, with the second and third agents in public beta.